Charges for a personal Claude plan can continue after a person has moved their account into a Team or Enterprise organization, and even after that personal account is closed. This happens with Pro, Max, and Ultra subscriptions bought in the Apple App Store, which Anthropic can't cancel or refund because Apple prohibits third-party cancellation. To stop the billing, the person cancels through their Apple ID settings, and a refund request goes to Apple.